Users of a hobbyist's board game rules assistant pick a model from a dropdown. He wants to offer only the choices that suit an agent that reasons between lookups, so he needs an exact allowlist.

Anthropic's tutorial "Build an agent that thinks across tool calls" covers this pattern on Claude Platform and lists these supported models:

```text
claude-fable-5-2
claude-mythos-5-2
claude-fable-5-1
claude-mythos-5-1
claude-fable-5
claude-mythos-5
claude-mythos-preview
claude-opus-5-6
claude-opus-5-5
claude-opus-5
claude-sonnet-5-6
claude-sonnet-5-5
claude-sonnet-5
claude-haiku-5-5
claude-haiku-4-5-20251001
claude-opus-4-8
claude-opus-4-7
claude-opus-4-6
claude-sonnet-4-6
claude-opus-4-5-20251101
```

Those twenty IDs can fill the dropdown. Two of them carry a date suffix, claude-haiku-4-5-20251001 and claude-opus-4-5-20251101, and he should copy both in full. For a default, claude-opus-5-6 is the model that the tutorial's own Python requests use.